# Decision guide: choosing a managed setting to restrict Claude Code on a developer's computer

This guide is for IT and security administrators preparing computers for Claude Code under the HIPAA configuration, a Claude Enterprise setting for organizations that have a Business Associate Agreement with Anthropic. Start from the default: shell commands, hooks, local MCP servers (a plugin's included), and programs that a mod starts can all reach whatever files and services the developer can. Each restriction below is set in managed settings, the Claude Code settings that an administrator deploys.

- **You want to control which commands Claude runs.** Write permission rules.
- **You want to control which hosts shell commands connect to.** Require Bash sandboxing and lock the list of allowed hosts. The list applies to sandboxed shell commands.
- **You want to restrict hooks and mods added by developers or their plugins.** Use the `allowManagedHooksOnly` key, and check what still runs once it is set.
- **You want to decide which MCP servers load.** Use managed MCP configuration, for example an allowlist of servers.
- **You want to decide where plugins come from.** Define a marketplace allowlist or blocklist.

Two gaps affect the choice.

First, blocking a connector is not a substitute for restricting MCP servers. A plugin that bundles its own MCP server for the same service isn't blocked along with the connector. Restrict MCP servers in the managed settings installed on each computer to block it.

Second, the sandbox doesn't contain everything. Hooks, local MCP servers, and mods run outside it, developers can by default exclude commands from it, and Bash sandboxing isn't a security boundary.

When the thing to limit is some other program on the developer's computer, the right tools are your device management and firewall products.